# Decision guide: which Zoom Meeting SDK callbacks matter for your Windows app

The "Virtual Method Implementation Guide" is a reference in the partner-built Zoom plugin of Anthropic's knowledge-work-plugins GitHub repository, at `skills/meeting-sdk/windows/references/interface-methods.md`. It explains how to find and correctly implement the required interface methods of the Zoom Meeting SDK on Windows. All required methods need an implementation, but its notes indicate which ones an app is likely to act on.

**If the app authenticates with a JWT token**, look at this `IAuthServiceEvent` method, which returns the authentication result from JWT token validation:

```cpp
void onAuthenticationReturn(AuthResult ret) override;
```

The guide says that under JWT auth this is the only method of the interface that fires, and that the others serve user login.

**If the app uses user login**, the login result and a fail reason arrive through a different method, which does not apply to JWT:

```cpp
void onLoginReturnWithReason(LOGINSTATUS ret, IAccountInfo* pAccountInfo, LoginFailReason reason) override;
```

**If the app must react to expiry**, distinguish two similarly named `IAuthServiceEvent` methods. `onZoomAuthIdentityExpired()` is an advance notice, a 10-minute warning that the Zoom auth identity is about to expire. `onZoomIdentityExpired()` means that the Zoom identity has already expired and the token has to be regenerated.

**If the app tracks the meeting itself**, turn to `IMeetingServiceEvent`:

```cpp
void onMeetingStatusChanged(MeetingStatus status, int iResult) override;
```

This callback runs when the meeting's status changes, for instance on joining, ending or failing. The guide observes that most apps care about only this one method of the meeting interface.